The cold-start-interview skill in Anthropic's commercial-legal plugin (repository anthropics/claude-for-legal) writes its result, the team practice profile, to `~/.claude/plugins/config/claude-for-legal/commercial-legal/CLAUDE.md`. It instructs Claude to create parent directories as needed and to use the lawyer's own words where possible. The skill describes the file as a living practice profile: it is the plugin config, and every other skill in the plugin reads it before doing anything.